**The thread helper's tool runner method**

`tool_runner` is available as a method on the Claude SDK helper for message threads, the beta feature that keeps a conversation on the server so each request carries only new messages. It gives you the SDK's beta tool runner working on that same thread. C# and Go take the tools as an argument.

| SDK | Call |
| --- | --- |
| Python | `thread.tool_runner()` |
| TypeScript, Java | `thread.toolRunner()` |
| C# | `thread.ToolRunner(tools)` |
| Go | `thread.NewToolRunner(tools)` |
| PHP | `$thread->toolRunner()` |
| Ruby | `thread.tool_runner` |